Kenji staffs the help desk at a logistics firm. A ticket about one particular integration makes him ask which roles are tied to it, and he would like his Go support tool to answer that for any integration he names.

In the Anthropic Go SDK, the beta method `client.Beta.Organization.Connectors.RBACRoles.List` lists the RBAC (role-based access control) roles for one connector. He passes a `context.Context`, the `connectorID` string and an `anthropic.BetaOrganizationConnectorRBACRoleListParams` value. The SDK sends GET /v1/organizations/connectors/{connector_id}/rbac_roles and returns `*pagination.PageCursor[anthropic.BetaConnectorRBACRole]`, which is a cursor-paginated page, along with an error.

```go
var params anthropic.BetaOrganizationConnectorRBACRoleListParams
roles, err := client.Beta.Organization.Connectors.RBACRoles.List(ctx, connectorID, params)
if err != nil {
	return err
}
```

Each call covers the one connector whose ID is in the path.